According to `build-zoom-phone-integration`, a skill in the partner-built Zoom plugin of Anthropic's knowledge-work-plugins repository, a Zoom Phone integration has three surfaces to choose from. The first is Smart Embed, which is an iframe plus postMessage. The second is REST plus webhooks. The third is URI launch, using `callto`, `tel`, `zoomphonecall` or `zoomphonesms`. Making this choice is step three of the skill's common lifecycle pattern.